# Design Note: Model Assumptions for a Long-Document Service on the Claude API

Our service caches large manuals as prompts, answers questions about them, and produces long reports. This note records the numbers behind model routing.

**Sizing input.** Claude Opus 5.6, Claude Sonnet 5.6 and Claude Haiku 5.5 each provide 1M tokens of context. We budget that as roughly 555k words, or 2.5M Unicode characters, which is the yield of the current tokenizer introduced with Claude Opus 4.7. The estimate of about 750k words belongs to earlier models.

**Candidates.** Per million input / output tokens, Claude Opus 5.6 costs $4 / $20 and Claude Sonnet 5.6 costs $2 / $10. Both have always-on adaptive thinking, where the model decides how much to think, and an October 2026 reliable knowledge cutoff. Claude Haiku 5.5 starts from $0.10 / $0.50, has a June 2026 cutoff, and is listed as adaptive with no "always on" label. All three default to `medium` effort.

**Cache reads.** The estimator stores a rate per model, as a share of base input price. It uses 5% for Claude Opus 5.6, Opus 5.5, Sonnet 5.6 and Sonnet 5.5, and 2.5% for Claude Fable 5.2, Mythos 5.2, Fable 5.1 and Mythos 5.1. Remaining models, including Claude Fable 5, use 10%.

**Long reports.** The three candidates stop at 128K output tokens on the synchronous Messages API. The `output-300k-2026-03-24` beta header permits up to 300k on the Message Batches API for Claude Opus 5.5, Opus 5, Opus 4.8, Opus 4.7, Opus 4.6, Sonnet 5.5, Sonnet 5, Sonnet 4.6 and Haiku 5.5. Among our candidates only Claude Haiku 5.5 is listed, and Claude Fable 5 is not.